**Why is my plugin's description chopped off, and where did its display name come from? I set neither in `plugin.json`.**

Both probably came from a top-level `SKILL.md`. In an upload to the Plugins API (Claude Enterprise only), that file adds to the manifest when its frontmatter declares plugin components under a manifest key such as `commands` or `mcpServers`.

In that case the frontmatter's `name` becomes the manifest's `displayName`, cut to its first 64 characters. A `description` that the manifest takes from the same file is cut to its first 500 characters.

To control the text, shorten the frontmatter values or set `displayName` and `description` in `.claude-plugin/plugin.json`, which wins when both files set a value. The limits there are also 64 and 500 characters.